The Google Drive connector can give Claude the comments in a Google Doc, Google Sheet, or Google Slides file. To have Claude read them, the user asks about the comments in their message. With the connector turned on in the conversation, a message such as "Read the launch plan doc and summarize the comments on it" names the comments as part of the request.